**Q: How would I cap the length of a single Claude reply from Python without the cap sticking for the rest of the chat?**

Use a turn-scoped system message, a beta feature of the Claude Messages API. With the Python SDK, call `client.beta.messages.create`, pass the beta name in `betas`, and put the system message after the user turn:

```python
client = anthropic.Anthropic()

response = client.beta.messages.create(
    model="claude-opus-5-6",
    max_tokens=4096,
    messages=[
        {"role": "user", "content": "Summarize where the database migration stands."},
        {
            "role": "system",
            "clear_at": "next_user_message",
            "content": "The reader is on call: keep this reply under 50 words.",
        },
    ],
    betas=["mid-conversation-system-clear-at-2026-08-21"],
)
```

The model receives the length limit for this turn. Once a later user message exists, the limit stops reaching the model, though you leave it in the array.